The Claude Console is the web interface where a customer of Claude Platform on AWS views three things: usage, cost, and workspaces. Claude Platform on AWS is the offering in which Anthropic operates Claude while AWS supplies authentication, IAM-based access control, and billing integration. Its customers enter the Claude Console, found at https://platform.claude.com/, by signing in through the AWS Console. Subscription and billing management happen elsewhere, in AWS Marketplace.